**I assumed the public directory was the only way to ship a Claude plugin. Do I have to list mine there?**

No. Anthropic's directory is one of three ways to distribute a working plugin:

- **Your organization:** on Team and Enterprise plans, an Owner can make the plugin available to members or installed by default.
- **Your own marketplace:** list the plugin in a Git repository's `marketplace.json`, and anyone you give the URL to can add it in claude.ai or from the Claude Code command line.
- **The directory:** submit it from the developer portal at https://claude.ai/directory/manage so people can find and add it on claude.ai.

An internal tool fits the first route, a plugin for people you share a link with fits the second, and one meant to be discovered fits the third.